An imminent threat of violence can lead Anthropic to keep specific records under its own encryption, even for a customer using customer-managed encryption keys (CMEK). So can an offensive cyberattack or the development of CBRNE weapons. These examples belong to one of three narrow preservation cases, alongside legal retention duties and violations of Section D.4 of the Commercial Terms of Service or equivalent terms. The case they illustrate is named exigent risk of serious harm.